**Worked example: a nine-minute data export on a message thread**

An agent built on Claude's Messages API uses async tools, where a tool call can keep running while the conversation goes on and its output is delivered afterward as a *late result*. The agent also uses a message thread, a beta feature (header `message-threads-2026-08-12` on every request) that stores the conversation on the server so that later requests carry only new messages. A user asks for a large export.

**10:00, create.** The first request has `"thread": {"type": "create"}` and the full `messages`, `system` and `tools`. The `tools` list contains the export tool and also the wait tool that belongs to the async tools pattern. This is the only chance to declare it on this thread, since a continue request that sends `tools` gets a 400.

**10:01, last activity.** The export is running and the user stops typing. A thread expires 5 minutes after its last request.

**10:09, the export finishes.** The code sends `"thread": {"type": "continue", "previous_message_id": "<latest response id>"}`. The late result sits in the first message of that request, ahead of the text that accompanies it. The placement is correct, but the call has outlived the thread, and the API answers 404 with `error.details.error_code: "thread_not_found"`.

**10:09, replay.** The code takes its own copy of the conversation, appends the message with the late result, and sends everything as a new create request, again with `system` and `tools`. The replay succeeds because a create request takes any async tool result that a request without `thread` would take.

The replacement thread has the same short life. If a second export finishes after another long pause, the same 404 can return. On some threads, every request that carries a later result fails this way.